**Thread persistence in Claude Managed Agents multiagent sessions (beta)**

Threads, the per-agent event streams in a Claude Managed Agents multiagent session, are persistent. After a subagent has reported back, its thread keeps the conversation history. The coordinator, which is the agent doing the delegating, can send a follow-up to a subagent it called earlier in the session, and that subagent retains its prior turns. A follow-up message can thus build on the task and findings already present in the subagent's history.